Sometimes a slow tool finishes when the conversation still ends with a `user` message of tool results, for example after an empty Claude response was left out. An async tools loop on the Claude Messages API then merges the new results into that last message. A call's final result overwrites its first running result there. This overwrite doesn't suit progress updates, which must be handled differently. A Python dictionary keyed by `tool_use_id` does the merge:

```python
if last_results:      # results in the last message, no response stored since
    messages.pop()
for result in results:
    last_results[result["tool_use_id"]] = result
messages.append({"role": "user", "content": list(last_results.values())})
```